**The /design command in Claude Code**

`/design` is a command that Claude Code users can run to create, edit, and sync design projects for Claude Design.

```
/design
```

It is one of two routes for people who prefer to begin in Claude Code. The other is simply asking for a design from a session on desktop or in the terminal. Working from Claude Code, users can import a design into their codebase, turn their code into a live prototype, or let Claude carry a project all the way through.